**Is there a flag that tells me whether plugin scanning is enabled?**

*I assumed the Claude Plugins API would return some setting I could check, so my script can ignore scan results when scanning is off. Where is it?*

There isn't one. No field of the Plugins API shows whether content scanning, the check on a plugin version's files, is turned on. Unless you already know that it is off, treat a result other than `pass` or `warn` as blocking the version. When scanning really is off, a scan normally blocks nothing and you can go ahead with that version. The stored result still matters, though: if someone turns scanning on later, that result counts from then on.